About 31,200 median input tokens per call, spent turning a 900-line device log into five sentences, was the load of one subagent in the 2026-10-09 support-desk audit in anthropics/single-agent-loop-kit. Keeping that log away from the main agent made sense on those numbers, but only 7 lines mattered. A level filter on `fetch_device_logs` would shrink the read to a few hundred tokens and favour `fold`, moving the work into the main agent with a better tool. With that owner question open, `PLAN.md` gave diagnostics the verdict `as-tool` at medium confidence.